**Room per request at the highest reasoning levels**

An engineering firm's bridge-inspection summarizer moves Claude Opus 5.6 up to its most thorough reasoning level. The whole-job token allowance is generous, yet replies get cut off, because the per-request output limit is still the 4,096 from an early test.

These are separate limits on the Claude Messages API. A task budget (beta, header `task-budgets-2026-03-13`) is advisory and spans the agentic loop, while `max_tokens` is a hard cap on each request. When `effort`, the setting for how deeply Claude reasons about each step, is `xhigh` or `max`, set `max_tokens` to at least 64k so Claude Opus 5.6 has room to think and act on every request. A request fragment:

```json
{
  "model": "claude-opus-5-6",
  "max_tokens": 128000,
  "output_config": {
    "effort": "xhigh",
    "task_budget": { "type": "tokens", "total": 200000 }
  }
}
```